**Worked example: following one Zoom meeting with webhooks**

Suppose a backend has to react when one particular Zoom meeting starts and ends. Registering a webhook for that meeting alone is not possible, according to the event-subscription guide in the partner-built Zoom plugin for Claude: webhooks and WebSockets cannot be subscribed dynamically for a single meeting. They are configured at app creation time in the Zoom Marketplace portal and receive events for all meetings in the account.

The developer therefore does a one-time setup in the portal, under Event Subscriptions: choosing events such as `meeting.started` and `meeting.ended`, entering a webhook endpoint URL, and getting the webhook secret token.

At runtime the backend first calls `GET /meetings/{meetingId}` for details like topic, `join_url` and host. It then saves the ID. The guide's sample keeps IDs in a set:

```javascript
// Track which meetings we care about (use Redis/DB in production)
const trackedMeetings = new Set();
```

With the fetched details held in `meeting`, the sample adds the ID:

```javascript
trackedMeetings.add(String(meeting.id));
```

Third, events for every meeting arrive at the handler, `POST /webhooks/zoom` in the guide's flow. The handler filters by meeting ID and processes started, ended and participant events.

Account-level scope is the norm in Zoom, the guide says, covering most event subscriptions. WebSockets need the same filtering in the handler as webhooks do. The Reports API is account-level too, but there the meeting ID goes into the query.